Agents running side by side under `asyncio` need a place to receive messages, a way to block until one arrives, and a record of their state. In the Claude Cookbook's Python recipe for async multi-agent orchestration, one shared object holds an inbox list, an `asyncio.Event` and a status for every agent. An agent becomes "active" through `register(name)`. When a fresh name is needed, this method produces helper1, helper2 and so on, and registers each one:

```python
def new_name(self, prefix="helper") -> str:
    n = f"{prefix}{next(self._ids)}"
    self.register(n)
    return n
```

The class that provides all of this is `Hub`.